Three things can be read from one raw Claude API response in the Anthropic Java SDK. The status arrives as an `int` through `statusCode()`, the headers arrive as a `Headers` object through `headers()`, and the deserialized `Message` arrives through `parse()` if it is still needed. All three methods sit on the object that a `withRawResponse()` call returns, whose type is `HttpResponseFor<Message>` in the `com.anthropic.core.http` package.

```java
HttpResponseFor<Message> response = client.messages().withRawResponse().create(params);

int status = response.statusCode();
Headers responseHeaders = response.headers();
Message reply = response.parse();
```